Activity records about a file, such as `claude_file_uploaded`, stay in the Claude Compliance API's Activity Feed after the file is deleted. They remain for the 6-year retention window. The file's content is a separate matter: once the file has been deleted, the content is gone, and a request for the file returns a 404 `not_found_error`.